**If my Claude Approvals rule has `use` and also sets its own `verdict`, my verdict wipes out the copied one entirely, right?**

Not for `verdict`. In `.claude/approvals.yml`, the `use` key copies a map named under `locals` into a rule, and it carries seven keys: `verdict`, `override`, `if`, `paths`, `reuse`, `advisory`, and `findings`. Values written on the rule win, but the replacement works in two ways. Inside `verdict`, `findings`, and a `reuse` map, they replace the copied values key by key. For every other key, such as `paths` or `override`, the rule's value replaces the copied one as a whole.

```yaml
locals:
  strict:
    verdict: { claude: comments, seats: 2 }
rules:
  - purpose: "Docs take one person."
    paths: ["docs/**"]
    use: ["@strict"]
    verdict: { seats: 1 }
```

This rule changes `seats` to 1 and keeps the copied `claude: comments`.